A spreadsheet model has to update on its own when an input changes, and a pasted-in result such as `cell.value = 0.687` cannot do that. Writing the formula string `cell.value = "=E7/C7"` in openpyxl keeps the figure tied to its input cells. For this reason, margins, multiples and statistics must all be Excel formulas under Anthropic's comps-analysis skill in anthropics/financial-services, which describes a hardcoded margin as "a silent bug waiting to happen".